**Q: Where does the caching switch go in a Claude API request?**

In the Claude Cookbook prompt caching tutorial (August 14, 2024, Python SDK, model `claude-sonnet-4-5`), it goes on the content block you want cached. Add `"cache_control": {"type": "ephemeral"}` next to the block's `type` and `text`:

```python
{
    "type": "text",
    "text": "<book>" + book_content + "</book>",
    "cache_control": {"type": "ephemeral"},
}
```

Here `book_content` is a string holding the large document. That one key enables prompt caching, meaning the content is stored for reuse on later calls. For comparison, the tutorial's baseline call sends the same book block with no `cache_control` parameter, and that call is non-cached. Keep in mind that the first call carrying `cache_control` creates the cache entry and doesn't yet benefit from it.